**Code review: converting Claude's bounding-box points to original pixels (Python)**

This function was submitted for a pipeline that sends scans it cannot pre-resize to a standard-resolution-tier Claude model through the Claude API:

```python
def to_original(x, y, original_width, original_height):
    rel_x, rel_y = x / original_width, y / original_height
    return (rel_x * original_width, rel_y * original_height)
```

**Wrong divisor.** Claude's coordinates refer to the resized image it processed. Dividing and multiplying by the upload's own size returns the point unchanged. On the standard tier a 1075x1520 A4 page becomes 924x1307, and a corner reported at (462, 653.5) should land at (537.5, 760.0) on the original. The submitted code leaves it at (462, 653.5). The upload's dimensions are the input for computing the resized size, and the resized size is what the point is divided by.

**No clamping.** A returned point may fall slightly outside the image. Limit it to the resized dimensions first, so that it cannot map outside the original.

A revised version takes the resized dimensions explicitly:

```python
def to_original(x, y, resized_w, resized_h, original_width, original_height):
    x = min(max(x, 0), resized_w)
    y = min(max(y, 0), resized_h)
    rel_x, rel_y = x / resized_w, y / resized_h
    return (rel_x * original_width, rel_y * original_height)

print(to_original(462, 653.5, 924, 1307, 1075, 1520))  # (537.5, 760.0)
```

**Tier must follow the model.** Whatever computes `resized_w` and `resized_h` has to use the limits of the model actually called: an edge limit of 1568 and a visual token limit of 1568 on the standard tier, or 2576 and 4784 on the high-resolution tier. If the pipeline switches tiers and keeps the old limits, the recovered size is wrong and all points drift with no error raised.